# Decision Guide: Where Should You Start a Claude Design Design?

Claude Design turns a chat with Claude into designs, interactive prototypes, one-pagers and other visual work. Because it is an artifact template, it has several entry points. Choose by where you already are.

| Your situation | Where to start | What to do |
|---|---|---|
| You are discussing the material with Claude | The conversation | Ask for a design, or select Output > Design in the message box |
| You want to begin from a template | The Artifacts tab | Pick a Design template |
| You are in Claude Code, on desktop or in the terminal | Claude Code | Use `/design`, or ask Claude to turn your idea into a design |
| You are on a phone | The Claude app for iOS or Android | Ask in any conversation and check back later |

**From a conversation.** A request such as "Make a one-pager from this proposal" or "Mock up the onboarding flow we just discussed" is enough. Claude builds the design beside the conversation, and you refine it there.

**From the Artifacts tab.** If your library appears instead, open it and select "Artifacts" if you see tabs. When the page shows no templates, click "New" in the top right.

**From Claude Code.** The `/design` command creates a new design. A plain request in your own words also works.

**From iOS or Android.** Once the result is ready, you can view it full screen in the Artifacts tab, and you can edit it. Sharing settings are the exception: changing them requires Claude on web or desktop.